Worried about blank panels, a developer testing a Claude-based flat-pack furniture assembly helper starts inventing placeholder values for everything her small eval lacks. She ran each question once, never divided the questions into groups, and has no grader comments.

The placeholders are unnecessary. The hillclimb report renderer, which turns `state.json` into `report.html`, shows the optional fields that are present and hides those that are absent. She can leave the missing data out and supply only the required `metrics`, `variants` and `examples` arrays.

The same rule applies when the eval grows. Reps (repeated runs), splits (train, val and test scores), judge explanations, attachments and confidence intervals (CIs) all render once the state includes them. If she later adds a judge metric and its explanations are missing from `report.html`, the thing to check is whether her adapter put them in `state.json`.